**Nullable members of the `attestation` object**

`attestation` in Claude Compliance API Security posture results has four fields. `attested_at` is an RFC 3339 UTC string. `state`, `comment` and `attested_by` can each be `null`. `comment` holds at most 2,000 characters and is `null` when none was saved or `comments_status` is not `available`. `attested_by` contains `type` (always `user_actor`) and `user_id` (starting with `user_`). It is `null` when the key holds neither `read:compliance_user_data` nor `read:org_audit`, when the person's account is deleted or being deleted, or when the endpoint does not return who attested for the organization.